**What's the parameter for seeing a Managed Agents event while it's still being written? We use curl, the CLI and C#, so I need each spelling.**

The parameter is `event_deltas`, set on the stream connection in Claude Managed Agents (beta). Both session-level streams and per-thread streams can opt in. Its name varies by client:

| Client | Name |
| --- | --- |
| curl | `event_deltas[]` |
| CLI | `--event-delta` |
| Java, PHP | `eventDeltas` |
| C#, Go | `EventDeltas` |

An opted-in connection receives two preview event types, `event_start` and `event_delta`, collectively called event deltas. They live on the stream alone. The server never writes them to the session's event history, so they can't be retrieved there afterward.